A browser chat where a user can watch a research analyst work is the goal of one project in the anthropics/claude-quickstarts repository on GitHub. Tool calls appear in a live feed as they happen, the answer arrives token by token, and every turn leaves its tool calls behind as a trace that can be collapsed in the transcript. Each conversation is backed by a single persistent Claude Managed Agents session that does the research, while the chat surface belongs to Vercel's Chat SDK. The project is the Chat SDK × Claude Managed Agents quickstart in `managed-agents/chat-sdk`.